**Commit first when a background session edited its own worktree**

Edits that a Claude Code background session made in a worktree Claude created need to be committed while the session still exists, because that worktree goes away along with the session. Not every such directory is cleaned off the disk, though, which explains why `.claude/worktrees/` can grow over time. The action that triggers the worktree removal is deleting the session in agent view, the research preview screen for managing background sessions.